Halfway through an authentication refactor, a developer's Claude Code session is full of old test debugging that no longer matters. He wants to slim the session down and keep going, without writing up the state of the work himself.

The `/compact` command fits this case. It asks the model to summarize the conversation so far, then replaces the history with that summary. Anthropic's April 15, 2026 session management guide notes that it is lossy, but the user doesn't have to write anything, and Claude might be more thorough in including important learnings or files.

He can steer the summary by passing instructions:

```
/compact focus on the auth refactor, drop the test debugging
```

The guide suggests this command when a session is mid-task but bloated with stale debugging or exploration. The effort is low, and Claude decides what mattered.